Community Funding NZ is a plugin listed in the plugins section of the Claude marketplace and made by All Too Human. It gives an AI direct access to a free database of more than 380 New Zealand community grant funders. With that access, the AI can find funders and draft applications to them.